**IP allowlisting coverage: chats, projects and artifacts**

IP allowlisting, an Enterprise-only Claude feature that restricts access to approved IP addresses, covers an organization's chats and projects. It also covers artifacts, including Claude Docs and other artifact types, and artifact links shared within the organization. While the feature is on, all of these are available only from allowlisted IP addresses. Artifacts shared outside the organization are the exception, since the allowlist doesn't limit them.